**Why `example.com` isn't covered by its own wildcard**

Suppose an MCP App in Claude frames `https://example.com` but has declared only `https://*.example.com`. The site isn't matched, because the wildcard applies only to hosts beneath the domain. Adding `https://example.com` as a separate entry closes the gap. Subdomains served on another port can be covered by appending the port to the wildcard, for instance `https://*.example.com:8443`. When the server reaches Claude as a custom connector (added by a user through its URL), every site is written out individually and wildcards are left out. All of these entries belong in `_meta.ui.csp.frameDomains`.